**Reviewing spending by staff and freelancers**

At month end, Olumide, a bookkeeper for a software consultancy, has to go through what employees have claimed as expenses and what outside freelancers have billed. Both groups are managed through Remote, a global employment company, and he would like an AI tool to pull these records.

Remote MCP, the connector that Remote describes as a live, secure link between AI tools and its employment infrastructure, has four relevant tools in its Claude marketplace listing on claude.com:

```
list_employee_expenses
get_employee_expense_stats
list_contractor_invoices
get_contractor_invoice
```

Two concern employee expenses: `list_employee_expenses` and `get_employee_expense_stats`. The other pair concerns contractor invoices, with `list_contractor_invoices` named for many invoices and `get_contractor_invoice` for a single one. Together they cover both halves of Olumide's review. He can add the Remote connector from its listing with "Add to Claude."